Can you remove your own storage bucket, or revoke Anthropic's access, as soon as no workspace points to it? In the Enterprise Frontier Safeguards beta, the answer is no if a workspace used that bucket earlier: both the bucket and Anthropic's access must stay. You can recognize a bucket in this state, formerly used and now unused, by its Claude Console status, **Draining**. Code that reads an Amazon S3 bucket through the Admin API sees the value `draining` in `status.type`.